**Has anyone tried these activities with teachers?**

An assistant superintendent is choosing material for a staff training day. Last year's activities fell flat, and he suspects that nobody had run them with working teachers beforehand. This time he asks one question of every option: were the activities tried out first?

For AI Fluency for K-12 Educators, the Claude Academy course from Anthropic and Teach For America, the answer is yes. During development, Teach For America piloted the exercises directly with teachers in order to gather concrete feedback. Piloting here means running the exercises with real participants as a trial.

He can record that the exercises were teacher-piloted, and note that the piloting was one of three contributions from Teach For America, alongside real classroom examples and pedagogical expertise.